Step 2 of the `dsar-response` skill, in the privacy-legal plugin of Anthropic's claude-for-legal repository, verifies the identity of someone making a Data Subject Access Request (DSAR). It follows the method recorded in `~/.claude/plugins/config/claude-for-legal/privacy-legal/CLAUDE.md`. Three common approaches are named. A request made from inside an authenticated, logged-in session confirms identity. A request from an email address on file is usually sufficient when the risk is low. High-value accounts and deletion requests call for additional verification, such as a challenge question, phone verification or an ID document.